A key for Claude's customer-managed encryption keys (CMEK) feature, when made in the AWS KMS console, has to be symmetric, meant for encrypting and decrypting, single-Region, and built on key material whose origin is KMS. The first two settings are **Key type** and **Key usage**. The other two, **Regionality** and **Key material origin**, sit under **Advanced options**. The key also gets an alias, and `anthropic-cmek` is one example. All of these are set in the wizard reached through **Customer managed keys** and **Create key**.